# Troubleshooting Claude Platform on AWS Setup in Ruby, PHP, Java and the `ant` CLI

These entries cover setup mistakes on Claude Platform on AWS, the Anthropic-operated access to the Claude API through AWS infrastructure.

**Ruby raises `NameError` on `AwsClient`.** The class name has `AWS` in capitals. Install the gems with `gem install anthropic aws-sdk-core` and write:

```ruby
client = Anthropic::AWSClient.new(aws_region: "...", workspace_id: "...")
```

The arguments can be dropped, leaving `Anthropic::AWSClient.new`, when `AWS_REGION` and `ANTHROPIC_AWS_WORKSPACE_ID` are set in the environment.

**PHP code was copied from the Ruby version.** The spelling differs between the two SDKs. PHP uses the `Anthropic\Aws` namespace and camelCase named arguments. Both Composer packages belong in the install, `composer require anthropic-ai/sdk aws/aws-sdk-php`:

```php
$client = new Anthropic\Aws\Client(awsRegion: '...', workspaceId: '...');
```

With the same two environment variables defined, `new Anthropic\Aws\Client()` is enough.

**Java dependencies are on different versions.** Keep `com.anthropic:anthropic-java-aws` at the same version as `anthropic-java`. The import is `com.anthropic.aws.backends.AwsBackend`, and the client is `AnthropicOkHttpClient.builder().backend(AwsBackend.fromEnv()).build()`.

**The `ant` CLI shows no error, but the setup is in doubt.** Silence proves little here, because `ant` doesn't throw when the workspace ID is missing. Run `ant auth status` to confirm the configuration. When `AWS_REGION` and `ANTHROPIC_AWS_WORKSPACE_ID` are both set, `ant` sends its commands to Claude Platform on AWS without any client being constructed. The one command excluded from that routing is `ant beta:worker`.